**Q: An iPhone user is missing features in our Zoom web meeting app. If they switch from Safari to the latest Chrome, won't that fix it?**

No, changing browsers won't change the feature set. Every browser on iOS and iPadOS, Chrome and Firefox included, runs on the same WebKit engine, so what the Zoom Meeting SDK for Web can do there is determined by the iOS version rather than the browser version.

The Zoom plugin's browser support reference, in anthropics/knowledge-work-plugins, lists three thresholds. iOS 15.2+ brings SharedArrayBuffer support. iOS 16.4+ adds 720p in landscape mode and WakeLock. iOS 17+ has improved WebRTC performance. Check which iOS version that user's phone is running.